Coming back to a long Claude Code conversation after a long break, or reopening it on a different model, can bring up a usage estimate before you continue. Typing or sending the first message after you choose **Resume** is what uses the estimated portion of your 5-hour usage limit. This prompt, which can show up on Pro, Max, and Ultra plans, is titled "Resume this conversation?".